A team building a trip itinerary planner in Rust likes its `match` statements fully spelled out. During code review, one developer proposes deleting the catch-all arm from the code that handles Claude's replies and listing every kind of reply piece by name.

That arm has to stay. A Claude API response arrives as content blocks, which the beta Rust SDK represents with the `ContentBlock` enum from `anthropic::types::messages`. A `match` on `ContentBlock` always requires a wildcard arm such as `_ => {}`, because the API can add new variants. The team handles the variants it cares about and lets the wildcard cover the rest. Here `message` is the result of `client.messages().create(params).await?`:

```rust
use anthropic::types::messages::ContentBlock;

for block in &message.content {
    match block {
        ContentBlock::Text(block) => println!("{}", block.text),
        _ => {} // always required: the API can add variants
    }
}
```